Halfway through retiring the Slack channels of sold properties, a real estate agency's batch script logs a `503` for one of them. The developer isn't sure whether the channel is half deleted or whether an administrator must step in.

Neither applies. A request to remove a channel through the Claude Tag API (beta, Claude Enterprise organizations only) usually needs Claude off, so the API checks whether Claude is on. When it can't read the settings that this check needs, it returns `503` and removes nothing. The remedy is to send the same request again.

The script should put `503` results in a retry list and keep them apart from `400` results, which call for something else. `slack_channel_enabled` means turning Claude off on the channel itself. A `400` with no `error_code` means skipping a group direct message or asking an organization owner to remove the channel in claude.ai.